A weather-alert service for farmers publishes its alert format to partners, and the TypeScript team wants Claude to receive that schema exactly as published. They have already cleaned it by hand and want no rewriting on the way out.

They use structured outputs on the Claude API, where the response follows a JSON schema, through the Claude TypeScript SDK helper `jsonSchemaOutputFormat()`. Left at its default, the helper transforms the schema in the same way `zodOutputFormat()` does. A second, optional argument of `{ transform: false }` switches this off, and the schema goes out unchanged.

```typescript
const response = await client.messages.parse({
  model: "claude-opus-5-6",
  max_tokens: 1024,
  messages: [{ role: "user", content: "Extract the alert: frost tonight in the valley." }],
  output_config: {
    format: jsonSchemaOutputFormat(alertSchema, { transform: false })
  }
});
```

`alertSchema` is the team's plain JSON schema. Sent untouched, it must already have `additionalProperties` set to `false` on every object and contain no unsupported features, which return a 400 error.